**Q: Python SDK, Claude Messages API. Where does the effort value go, and do I need to enable something first?**

Nothing needs enabling, as effort is always on in the Messages API for models that support it. Put the level in `output_config` on the request:

```python
import anthropic

client = anthropic.Anthropic()

response = client.messages.create(
    model="claude-opus-5-6",
    max_tokens=4096,
    messages=[{"role": "user", "content": "Compare queues and event streams"}],
    output_config={"effort": "medium"},
)
```

This call runs Claude Opus 5.6 at `medium` effort. Effort controls how many tokens Claude spends, trading thoroughness against token efficiency. Leave the value out and the model's default level applies. That default differs by model, so setting it explicitly is the better habit.